**Q: The third-party MCP server we call keeps changing its tools. As far as I know the Claude API always uses whatever the server offers right now, so we're stuck with that?**

You have a way around it. In the MCP connector (beta, Messages API), the `mcp_toolset` entry that configures a server's tools takes an optional `tools` array: a pinned copy of that server's tool list. With the list pinned, a change on the server doesn't alter what Claude receives partway through a conversation.

Pinning depends on the beta header. Send `mcp-client-2026-09-15` or `mcp-client-2026-11-21`; `mcp-client-2025-11-20` doesn't support it. Choose one MCP beta header that your platform accepts, since combining `mcp-client-2026-11-21` with another `mcp-client` header returns a 400 error.